Aiko, a product manager new to research, coded her interview notes so thoroughly that she ended up with twenty separate themes. Her director skimmed the draft and asked which ones actually mattered.

Anthropic's product-management plugin addresses this in its synthesize-research skill, which warns Claude to resist the temptation to synthesize too many themes. Its position is that "5-8 strong findings are better than 20 weak ones," and its workflow likewise aims for 5-8 major findings in the Key Findings part of the report. To rank candidates, the skill has Claude count how frequently each theme appears across participants, assess impact severity, and place themes in a priority matrix. High frequency with high impact marks top priority findings, while low frequency with low impact is noted but deprioritized. Applied to Aiko's list, that sorting shows which handful of themes should lead.